**Where an existing object name blocks a write**

Transcripts, the transcripts setup probe, review summaries and review notices can only be stored under names that are still free in a customer-held Amazon S3 bucket for Enterprise Frontier Safeguards (EFS). Review cases (`review-cases/*`) are the exception: their write statement has no such requirement. The Terraform setup file enforces the rule by demanding an `If-None-Match` header on those writes, expressed as the condition `Null = { "s3:if-none-match" = "false" }`.